**Design note: caching plan for a 14-tool agent on Claude Sonnet 5**

*Problem.* An agent on the Messages API resends its tool definitions, system prompt, question and accumulated tool results with every request, and pays for them all as input tokens. For an agent with many tools, the definitions are a block that repeats unchanged.

*Approach.* Prompt caching comes first because it is a one-line change. The API stores the request's prefix, the part up to a cache point. There are two ways to set that point: put `cache_control` on the last tool, or use automatic caching, which takes one `cache_control` field at the top level of the request and leaves placement to the API.

*Price and lifetime on Claude Sonnet 5.*

| Action | Multiple of normal input price |
|---|---|
| Read the cached prefix | 0.1 |
| Write the default five-minute cache | 1.25 |
| Write a one-hour cache | 2 |

Each use of the prefix renews its five minutes. Traffic with longer gaps needs `"ttl": "1h"` added to `cache_control`. Sonnet 5 also requires a prefix of at least 1,024 tokens; below that it caches nothing and raises no error.

*Evidence.* A Claude Academy demo recorded in September 2026 on `claude-sonnet-5` cached 14 tool definitions totalling 3,305 tokens. Across the same eight questions, input cost was $0.0554 without the cache and $0.0154 with it. Newer models may differ.

*Next step.* Programmatic tool calling, in which a script written by Claude calls the tools, cuts a different part of the cost: the tool results. It gets tested second, by running typical traffic with and without `allowed_callers` on the tools and comparing billed input tokens.